A school timetabling service bills each district for AI usage. Its invoicing script multiplies the token totals at the top of each response by one price, although a second, stronger model is consulted during hard scheduling conflicts.

That consultation is the advisor tool (beta, header `advisor-tool-2026-03-01`) in the Messages API. The main model, called the executor, pauses to ask an advisor model, which runs as its own sub-inference at its own rates. Its tokens are deliberately kept out of the top-level `usage` totals, so the script never counts them. Price each entry of `usage.iterations[]` by its `type`: `"message"` at executor rates, `"advisor_message"` at advisor rates.

```python
for step in response.usage.iterations:
    if step.type == "advisor_message":
        charge_at_advisor_rate(step)   # your pricing function
    elif step.type == "message":
        charge_at_executor_rate(step)  # your pricing function
```

This Python loop covers both models.